One shared routine handles every piece of a streamed reply in a construction firm's site-planning bot: note the opening, collect the increments, finish at the close. It captures search queries correctly, yet the found pages are always missing.

The two web search blocks in a Claude Messages API stream deliver data in different ways, as Anthropic's `claude-opus-5-6` example shows. The `server_tool_use` block, which is the call, streams its input through `content_block_delta` events. The `web_search_tool_result` block sends no deltas. Its `content` array is already inside `content_block_start`, and the next event closes it (shortened):

```sse
event: content_block_start
data: {"type":"content_block_start","index":2,"content_block":{"type":"web_search_tool_result","tool_use_id":"srvtoolu_014hJH82Qum7Td6UV8gDXThB","content":[...]}}

event: content_block_stop
data: {"type":"content_block_stop","index":2}
```

The fix is a branch on block type: accumulate deltas for the call, and read the results from the start event of the result block.